**The policy-starter skill: what it is and where it stops**

The policy-starter skill is part of the ai-governance-legal plugin in Anthropic's claude-for-legal GitHub repository. Its job is to draft an AI usage policy for a firm, working from published model policies and adapting them to the team's practice profile, the file in which the plugin records the team's AI role, regulatory footprint and existing positions. The skill describes itself as a research-and-synthesis tool, and what it produces is a draft for attorney review and adoption, not a finished policy.

The skill explains why it exists. By its account, a lot of firms and in-house teams have no written AI usage policy yet. Others, it says, are running on a 2024-vintage policy that doesn't mention the state AI laws, the EU AI Act implementing acts, the 2025 COPPA amendments, or what the team actually ended up doing with Copilot and Claude for Work.

Invented policy language is ruled out as a way to fill that gap. Claude is told to search for and read the ABA AI Toolkit, state bar guidance, ILTA's model policy, CLOC's templates, and peer-firm or peer-company policies that are public. It is then to cite what each of these says and adapt it.

The resulting draft is meant to be carried to a decision-maker: a GC, managing partner, executive committee, board, head of IT or head of HR. The skill does not finalize the policy, distribute it or publish it. On the hard calls it does not even recommend a specific position; it surfaces the choices.